A Claude Enterprise organization that runs its own AI security server may want that server to decide on a member's upload before claude.ai stores it. For some files, this is possible: the server can either allow the file or deny it ahead of storage. The capability belongs to Inference hooks and is called file checks. As of December 4, 2026, it is a beta feature for Claude Enterprise organizations.